Caylent is listed in the Preferred tier of the Claude Service partners directory on claude.com. It says it is an AWS (Amazon Web Services) Premier Tier Services Partner, an Anthropic Preferred Services Partner and an AWS Managed Services Provider. According to its listing, Caylent combines Anthropic and AWS expertise with proprietary accelerators and an agentic delivery system.